Before wiring anything into a deployment tool, Farah Markovic wants one terminal command that proves her key can create an access set for Claude in Slack.

The smallest working request goes to Create Bundle in the beta Claude Tag API; a Bundle is a named set of access for a Slack channel or workspace:

```bash
curl https://api.anthropic.com/v1/organizations/claude_tag/bundles \
    -H 'Content-Type: application/json' \
    -H 'anthropic-version: 2026-10-21' \
    -H 'anthropic-beta: experimental-claude-tag-2026-10-21' \
    -H "Authorization: Bearer $ANTHROPIC_API_KEY" \
    -d '{
          "display_name": "display_name"
        }'
```

She replaces the name with her own. The key must be an organization-level scoped API key with `write:claude_tag`. A 200 response returns the new Bundle, which grants nothing and is attached to nothing. Each run creates another Bundle, and Bundles can be deleted only in claude.ai, so she runs the test once.